**`events.send_` inside a span (Anthropic Ruby SDK, beta namespace)**

`events.send_` is the tail of `client.beta.sessions.events.send_`, the Anthropic Ruby SDK method for sending a session event. It lives under `client.beta`, and the final underscore is part of the method's name. Running it within a `tracer.in_span` block connects the call to the application's OpenTelemetry trace, with the application's span containing the SDK span.

```ruby
tracer.in_span("summarize_issues") do
  # call client.beta.sessions.events.send_ here
end
```